`write:rbac_groups` does more than manage groups once `write:members` sits beside it on the same Enterprise Admin API key. The combination unlocks three Claude Enterprise user management actions: setting the `managed` role during a role change, setting the `managed` role on an invite, and assigning groups on an invite. Each of the three requires both scopes, so a key that holds only one of them isn't enough.